`"pause_turn"` is the `stop_reason` that marks unfinished work by server-executed tools in the Claude API, meaning tools such as `web_search` and `code_execution` that Anthropic runs. Their internal loop has a limit on iterations. When Claude reaches that limit while still working, the response carries this value in place of `"end_turn"`:

```
stop_reason: "pause_turn"
```

An application should not read such a response as the final answer, because the task has not been completed.